**Decision guide: how srt covers a `denyWrite` path that does not exist (Linux)**

On Linux, Anthropic Sandbox Runtime (srt) relies on bubblewrap, which blocks a path by mounting over it. A missing path under a writable directory normally receives a mount point, an empty read-only file or empty directory that is visible on the host while a sandbox lives. These questions show when the outcome differs.

**1. Does a file lie above the path?** With `denyWrite: ["f/x"]` where `f` is a file, nothing can be mounted below it. srt binds `f` itself read-only, which keeps it in place.

**2. Does the directory refuse you in a way you cannot lift?** Another user's directory that you may not write, a read-only file system and an immutable directory all qualify. No mount point is made, and the deny holds because the sandboxed command cannot create the path either. If the owner, an administrator or a remount lifts the refusal while a command runs, that command can create the path.

**3. Is it your own directory, closed only by its mode?** The mount point is kept, since the command could open the directory with `chmod`.

**4. Is it a Windows drive under WSL 2 (`/mnt/c`, a 9p mount)?** The Windows access control list governs creation there, and Linux learns nothing about it. The library makes the mount point at wrap time rather than waiting for bubblewrap, and it remains until `cleanupAfterCommand()` or `reset()`, even when the command never runs. A folder that accepts subfolders but not files, such as `C:\`, gets an empty directory for a file deny.